The Claude Desktop app supports Claude Code MCP skills in local sessions you start there, but not from every kind of server. MCP skills are skills an MCP server provides alongside its tools. They aren't supported from claude.ai connectors in SSH and WSL sessions, from Desktop extensions, or from servers defined in `claude_desktop_config.json`.